**Odd one: `/fast on` works in my Claude Code terminal, but anywhere else I get "Fast mode has been disabled by your organization". How can it be both?**

That pattern matches the per-session opt-in setting. When your organization's managed settings contain `fastModePerSessionOptIn: true`, Claude Code accepts `/fast on` only in an interactive terminal session and refuses it everywhere else.

The refusal reuses the message shown when fast mode hasn't been enabled for the organization or when managed settings set `fastMode: false`, so the text alone can mislead. With this setting in place, an interactive terminal session is where you can turn fast mode on.